**Q: In the ELA rules of `k12-lesson-differentiation`, a vocabulary box at the top of the worksheet uses up one of my scaffold slots, right?**

No, it doesn't. The scaffold density cap in Anthropic's `k12-lesson-differentiation` skill limits embedded scaffolds to 1–2 per task, and it sorts supports into three types:

- **Embedded supports count.** These are printed on every task, such as an organizer, sentence support or annotation cue.
- **Header-level features do not count.** A vocabulary box or sentence supports at the top of the page belong here.
- **Teacher-side supports do not count.** Read-aloud permission, conferring prompts and manipulatives belong here.

Placement matters for sentence supports: printed on every task they count toward the cap, while at the top of the page they do not.